**Interpreting one afternoon's symptoms: a limit, a gap, no email, and a paused agent**

Marco opens the console of a self-hosted Claude Managed Agents server and notes four things about risk detection, the feature that reviews agent sessions and can flag them, send email, or pause agents.

**"Risk detection limit reached."** Checks have reached the daily spend limit, which resets at 12:00 AM UTC. After the reset, Marco can click **Run check** or leave it to the daily check. The page can also show **Couldn't check any sessions** in this state. An administrator who selects fewer agents can keep checks under the limit.

**Last checked 6 of 9 sessions.** The page offers only this count. Reaching a limit is one reason that a check leaves sessions out, and oversized sessions are another. To learn which three were missed, Marco searches the server log for `session left out`, `session not reviewed`, `call failed`, and `no usable reply`. A gap that grows might indicate that the server lost access to the model.

**No email.** None was due. Emails about flagged sessions go out only when a daily check finds new high-risk ones, and a check that fails or reaches the spend limit sends nothing. If a restart had failed the daily check, the email would wait for the next daily check. Had a message been due, the next steps would be a test email and a log search for `risk detection email` and `refused some addresses`.

**An agent paused again.** It was resumed earlier but still met the "Pause agents automatically" rule. As long as that holds, the next check can pause it again.